**Q: I've been creating Workspaces against `api.anthropic.com` for a while. We're moving to Anthropic-managed Claude on Google Cloud, and I assumed I'd just swap the hostname and keep the path. Is that enough?**

No, the host and the path both change for the Claude API's Create Workspace endpoint (beta). The host becomes `claude.googleapis.com` in place of `api.anthropic.com`, and a prefix is inserted ahead of the path you already know:

```
# Direct Claude API
https://api.anthropic.com/v1/organizations/workspaces

# Google Cloud, Anthropic managed
https://claude.googleapis.com/v1/projects/<Google Cloud project>/locations/global/claudeOrganization/invoke/v1/organizations/workspaces
```

The prefix is `/v1/projects/<Google Cloud project>/locations/global/claudeOrganization/invoke`, and the familiar `/v1/organizations/workspaces` follows it unchanged. As a result, `v1` appears twice in the Google Cloud address, once at the start of the prefix and once at the start of the original endpoint path.